**Why is `contact[:plan_interest]` nil?**

*I defined `plan_interest:` as a symbol key in the schema I sent through the Claude Ruby SDK, so the parsed result should have symbol keys too. It doesn't.*

The way you wrote the schema's keys doesn't carry over to the parsed answer. With structured outputs, Claude's schema-constrained answer arrives as JSON text in a content block, and `JSON.parse` turns that text into a hash keyed by strings:

```ruby
text = response.content.find { it.type == :text }.text
contact = JSON.parse(text)
contact["plan_interest"]   # "Enterprise"
```

Here `response` is the return value of `client.messages.create`. The symbol that does matter is `:text`: compare each block's `type` against it to select the text block, then read that block's `.text`. After parsing, look fields up with string keys such as `"plan_interest"`.